A link status check tells an app that uses Linked billing (Claude Platform OAuth, beta) whether a customer is still linked. There are three points at which to run it:

- **When a request is refused:** find the refusal's cause, and check whether the link remains.
- **Before you bill:** check when the customer starts something in your product that bills them.
- **On a schedule:** check every customer to keep your view of who's linked current.

More frequent checks reveal an unlink sooner but cost more requests.